The archive operation on a Claude Platform workspace cuts off access to the workspace's files and message batch results without deleting them. Afterward you can neither download nor delete that data, and the archive can't be undone. This matters when you archive a workspace in order to delete its attached user profile, an end customer's record. Before archiving, take out whatever you still need and delete whatever you have to erase.